The `session.error` event is how errors reach an application from a Claude Managed Agents session (beta). A Python handler can read the description from `event.error.message`, guarding against an empty `event.error` by substituting `"unknown"`. It then prints the result and exits the loop. The variable `stream` below is a stream opened with `client.beta.sessions.events.stream(session.id)`.

```python
for event in stream:
    match event.type:
        case "session.error":
            error_message = event.error.message if event.error else "unknown"
            print(f"\n[Error: {error_message}]")
            break
```